**Invoice extraction with structured outputs, streamed. The connection reset left me with unfinished JSON. Ask Claude to complete the rest?**

Don't. Delete the fragment and send the same request again from the start.

Ordinary Claude Messages API streams can often be rescued by saving the received text and sending a continuation request. That continuation uses a user message on Claude 4.6 and later models and an assistant message on Claude 4.5 and earlier. A stream that uses structured outputs is the exception to this method, and so is a stream that uses strict tools. In both cases, continuing from partial output is the wrong move.

In your error handler, check whether the request used either feature. If it did, go to a full resend rather than the continuation path.